Moving from a fare estimate to a booked ride involves a handoff. Every ride request passes to the official Uber app, where, according to the Claude marketplace listing, it is completed securely. A user working in Claude can go straight into booking a trip in that app by way of the Uber plugin for Claude.